On her first week holding the pager, a junior site reliability engineer sees changes piling up unmerged and has a dozen dashboards open with no idea which to read first.

The merge-queue triage reference in Anthropic's anthropics/oncall-kit repository, a worked example with fictional content, puts its first checks in a fixed order:

1. **Depth vs. throughput:** compare how many pull requests are waiting with how fast they are merging.
2. **Is the head stuck?** Look at the pull request at the front of the queue.
3. **Timeline:** list what changed during the window.
4. **Merge wave check:** see whether a high commit rate with a finished green trunk build accounts for it.

She doesn't have to run all four. The heading reads "in order — stop when the timeline explains the symptom", so the checking ends once the symptom is explained.